Preserved thinking, the Claude API's reuse of `thinking` blocks replayed from earlier turns, can skip a block because of its origin. If a different account produced the block and that account is no longer in good standing, the API may leave it out. The call still succeeds, and the model replies without that block's reasoning. Since no history edit is involved, fixes for edited conversations do nothing here. The rule covers requests to Claude Fable and Claude Mythos models, Claude Opus 5, 5.5 and 5.6, Claude Sonnet 5.5 and 5.6, and Claude Haiku 5.5.